**Q: If I don't give Claude a house style, what fonts and colors will a comps spreadsheet from Anthropic's market-researcher plugin use?**

The comps-analysis skill, part of the market-researcher plugin in Anthropic's financial-services GitHub repository, includes an Excel formatting checklist for comparable company analyses ("comps"). The checklist is optional and is meant to be adapted to the user's preferences. Its defaults are:

- Font: Times New Roman, 11pt for data and 12pt for headers
- Section headers: dark blue #17365D with white bold text
- Column headers: light blue/gray #D9E2F3 with black bold text
- Statistics rows: light gray #F2F2F2

These values are fallbacks. The checklist asks for your preferred font and for headers and statistics rows formatted per your template, so your own style replaces the defaults.